**How do I tell Claude Opus 5.6 that a tool call didn't work? My `convert_currency` function just rejected an unknown currency code.**

Still send a tool result, and flag it as a failure. On the Claude API, a `tool_result` is the message that returns your tool's output to Claude. When the execution fails, set this field on it:

```json
"is_error": true
```

Pair the flag with an informative error message. "Unknown currency code XYZ; expected a code such as USD or EUR" gives Claude far more to work with than "failed". Given a result like that, Claude Opus 5.6 will typically acknowledge the error and then either try a different approach or ask for clarification, such as asking the user which currency they meant.